Researchers at a small lab keep asking their administrator, Ingrid, for copies of their own Claude chats. She is an Owner of the lab's organization, and each request so far has meant asking the Primary Owner to pull everyone's data and then picking out one person's conversations.

Claude has a setting that lets users export their own chats without exporting the whole organization. Both Owners and Primary Owners can switch it on, so Ingrid can do it herself:

1. Go to Organization settings > Data and privacy.
2. In the "Data management" section, turn on "Allow members to export their own data."

From then on, each researcher exports from Settings > Privacy in Claude on the web or Claude Desktop. Every such export covers that user's own chats and leaves out the contents of uploaded files.